Ten weeks of validity remain on the certificate authority (CA) that a cheese producer uses for Claude's connection to its aging-cellar logs. The developer considers that plenty, yet setup stops with `the CA that you supply is not usable`.

Claude Enterprise MCP tunnel setup requires a supplied CA to be able to issue a server certificate for that certificate's full 90 days. When the message names this requirement, a new CA is needed, and the procedure to follow is replacing your own CA.

One warning applies: if the refused CA is the one in use, revoke nothing at this point. Revoking a CA makes requests fail immediately on any install that still uses it, until an Owner adds it again or you replace it.